Get chat messages and the project attachments endpoint are the two suppliers of file and artifact IDs in the Compliance API for Claude Enterprise. The first gives each message's `files`, `generated_files`, and `artifacts` arrays. The second covers uploads made at the project level. Chat files, generated files, and chat artifacts have no independent listing, so every download starts from one of those IDs. Artifacts returned by List code artifacts, such as Claude Docs documents, are the exception.